Every service at a food-delivery company lives in one enormous repository, and a platform engineer there doubts that an AI coding tool can cope with something that size. Before rolling anything out, he wants to know whether it will work and where to begin.

According to Anthropic's article "The path to an AI-native SDLC: where and how to start," published December 17, 2026, Claude Code does work on a very large monorepo, meaning one repository that holds many packages. The condition is that a larger repo needs more careful setup. The article recommends starting with one package or subsystem and launching Claude from that directory. Starting there means Claude loads the local CLAUDE.md, the instructions file for that area, along with the shared root file. The engineer could choose the courier-dispatch package and launch Claude Code from its folder.